A developer working with preserved thinking in the Claude Messages API has two things to check before setting its field in the `thinking` object. First, the thinking type must be `"adaptive"` or `"enabled"`, since the other two types, `"disabled"` and `"between_tools"`, accept no extra fields. Second, the request must opt in to the beta `thinking-binding-controls-2026-08-01`. With both conditions met, the request can include `block_binding`, which is optional for either type and can sit next to `display`.